# Decision guide: ordering and revising an uplift plan in modernize-brief

An uplift, in Anthropic's code-modernization plugin, is a version bump within the same stack. The modernize-brief command normally orders its phases leaf-first, with libraries ahead of the apps that use them. These questions show when the plan departs from that order and when it is rewritten. The first three are overrides that the uplift command re-applies at execution, and the brief and that command must never disagree on them.

**Does the test framework or runner support the target?** If the delta catalog (`DELTA_CATALOG.md`) shows that it does not, migrating the harness is Phase 1 on its own. Cases include NUnit 2 or MSTest v1 on modern .NET, JUnit 4 without the vintage engine, and `nose` on Python 3.

**Does every consumer share one dependency delta?** An ORM major version or `javax` to `jakarta` needs a coordinated cut in a cross-cutting phase of its own, not an incremental leaf-first one.

**Does a shared node have consumers outside the scope?** The phase touching it must choose explicitly among keeping it buildable for old and new consumers (multi-targeting, publishing both), widening the scope to include them, or scheduling the break. It is never silently migrated in place.

**Do a phase's units share one recipe?** One representative unit is then named in the entry criteria as the first slice. Phase 1 is a pilot and the brief a hypothesis, since legacy systems hide their surprises in the build and the runtime rather than in the source code.

**Should the brief be regenerated?** After the pilot, that is the normal path. It is also justified whenever an input is newer than `MODERNIZATION_BRIEF.md`, whose header notes input timestamps. On a re-run where the brief is newer than every input, the command has Claude ask what changed.